# Code review: a streaming script on `AnthropicGoogleCloud`

A developer moved a Python script from the `Anthropic` client to `AnthropicGoogleCloud`, the Anthropic Python SDK client that reaches Claude through Google Cloud. The submitted version:

```python
import os
from google.oauth2 import service_account
from anthropic import AnthropicGoogleCloud

assert os.environ["ANTHROPIC_API_KEY"]

credentials = service_account.Credentials.from_service_account_file(
    "service-account.json",
    scopes=["https://www.googleapis.com/auth/cloud-platform"],
)

client = AnthropicGoogleCloud(
    location="us-central1",
    workspace_id="wrkspc_...",
    credentials=credentials,
)

with client.messages.stream(
    model="claude-haiku-5-5",
    max_tokens=1024,
    messages=[{"role": "user", "content": "Hello!"}],
) as stream:
    for text in stream.text_stream:
        print(text, end="", flush=True)
```

**Change requested: delete the API key check.** This client authenticates with Google credentials only and never reads `ANTHROPIC_API_KEY`. The assertion would stop the script over a value it does not use. `ANTHROPIC_AUTH_TOKEN` and `ANTHROPIC_BASE_URL` are ignored in the same way, so neither belongs in this job's configuration for the sake of this client.

**Approved: the service-account setup.** The credentials are built from `service-account.json` with the `https://www.googleapis.com/auth/cloud-platform` scope and handed over through `credentials=`. Leaving out `project` is correct here, since the client takes it from the service account.

**Approved: the model string.** `claude-haiku-5-5` needed no translation during the move. `AnthropicGoogleCloud` accepts the same first-party identifiers as the `Anthropic` client.

**Approved: the streaming loop.** `client.messages.stream(...)` is opened in a `with` block, and iterating over `stream.text_stream` yields the text piece by piece. Printing with `end=""` joins the pieces without added line breaks, and `flush=True` shows each one as it arrives.